**I've got a long Instagram DM thread with someone who might buy from me. I heard the Instagram plugin for Claude can do something with it if I just paste the text in. Is that right?**

That's right. Pasting a conversation is one of the two ways to use the Instagram plugin in the Claude marketplace, the other being to sign in with Instagram. When you paste a conversation, you get three things back: a reply drafted in your voice, a quick read of the lead (the potential customer in the thread), and a suggested next step. For your thread, that means a draft to answer with, a short assessment of the person, and a proposal for what to do next.